An unanswered call in a Claude Code mod test throws an error naming its event, because nothing lies below the hooks the test registers. Those hooks are added with a plugin's `on` and stand beneath the mod:

```ts
on('session.start', ($, e) => ({ cwd: e.cwd }))
```

Calls made on the engine's own `$`, such as `$.session.start`, travel through all of the mod's hooks, loaded as the mod ships. The `ui.render` event is answered with the node Claude Code draws. Such a test is handed both `$` and `on`, and gets `test`, `describe`, `expect`, `mock` and `tier` from `claude-code/testing`.